**Product manager here. An engineer suggested Claude's code execution tool for our sales Q&A feature. What actually happens when a user asks a question?**

The tool gives Claude a place to compute inside an ordinary Messages API conversation. When a request to a supported model such as `claude-opus-5-6` includes it, Claude first judges whether running code would improve the answer. If so, it works in a secure, sandboxed container, running Bash commands and creating, viewing or editing files. It then replies with its results, along with any charts, calculations or analysis it produced. A question about month-over-month growth in an uploaded sales file could come back computed, while a greeting gets a direct reply. The container has no internet access, so your data needs to arrive through the request, for example as an uploaded file.